The `harness/` directory of the Agent Battle workshop, in Anthropic's `anthropics/cwc-workshops` repository, contains logging, the `--eval` probes, `verify.py` and a Messages-API reference. The probes are single-turn decision tests that score a participant's agent configuration without a Minecraft run. They take about 30 to 60 seconds and are started with:

```bash
python3 my_agent.py --eval
```